Three question files in one round turn out to be identical, and the research engineer maintaining the run suspects a bug. It is intended. In escalated rounds of `/math-proof:siege` (math-proof plugin, anthropics/claude-plugins-official), from ESC_ROUND on, the Closing rule has the judge write one task asking for a proof of, or counterexample to, the missing statement, the single unproved step toward the goal. The judge saves it as the round's query q1 and copies it byte for byte with `cp` to q2 and q3. All three begin with this first line and name the missing statement as the open question they attempt:

```
kind: attempt
```

Three workers then try the same statement independently. The skill's reasoning is that independent attempts at one well-posed statement are worth more at this stage than one attempt each at three statements.